**Q: My older Claude Code plugin keeps its slash commands as Markdown files under `commands/`. My understanding is that those still load the same way skills do. True?**

That's correct. According to the README of the example-plugin in Anthropic's `claude-plugins-official` repository, the `commands/*.md` layout is a legacy format, but it is loaded identically to `skills/<name>/SKILL.md`. Only the arrangement of the files differs between the two. For new plugins, the README recommends the `skills/` directory format instead. If you want to compare the layouts, the example-plugin retains `commands/example-command.md` as a reference for the legacy one, alongside `skills/example-command/SKILL.md` in the preferred form.